Calls to `/v1/sessions`, `/v1/environments` and `/v1/agents` on the Claude API come under a HIPAA status of "Not eligible." The ruling is not specific to a single capability: it applies to all sub-features of Claude Managed Agents. One of those sub-features takes an existing memory store plus 1 to 100 past sessions and writes a cleaned-up store. It is called dreams, it is in research preview, and it shares the same lack of HIPAA eligibility.